**Skeptical engineer:** Two GitHub credentials for one Claude Managed Agents session looks redundant. Can't `GITHUB_TOKEN` cover the MCP tools too?

**Maintainer-style reply:** It can't, because the two credentials authenticate different things. The `authorization_token` on the `github_repository` resource gives git access to that repository, such as cloning and pushing. The GitHub MCP server authenticates with an OAuth credential kept in a vault, and the session receives that vault through `vault_ids`. In the Python SDK:

```python
session = client.beta.sessions.create(
    agent=agent.id,
    environment_id=env_id,
    vault_ids=[vault_id],  # MCP OAuth credential
    resources=[{
        "type": "github_repository",
        "url": "https://github.com/owner/repo",
        "authorization_token": os.environ["GITHUB_TOKEN"],  # git access
    }],
)
```

A pull request workflow uses both. The agent pushes its branch with the repository token, then opens the PR through the MCP `create_pull_request` tool using the vault credential.